**Q: So when Bain and Anthropic went public with their partnership, they'd already started joint client work, correct? And was there a plan for what came next?**

Correct. At the time of the August 25, 2026 announcement, Bain & Company and Anthropic were already working together on client engagements across multiple industries. Looking ahead, the two firms said that as the partnership developed, they expected to expand their collaboration wherever the highest-value opportunities exist. The same announcement named Bain a Global Premier partner, the top tier of the Claude Partner Network.